**Could Claude Cowork wipe my files without telling me while it's reorganizing things?**

Claude Cowork includes deletion protection for this. Before Claude permanently deletes any files, it needs your explicit permission. A permission prompt appears, and the deletion can't go ahead until you select "Allow." So if you ask Cowork to tidy a folder and the plan includes permanently removing some files, expect a prompt for that step, and check what is being deleted before you approve it. For tasks on local files, the Claude Desktop app also has to be open so Claude can reach them.